Aisha is a platform engineer whose company reaches Claude through Bedrock. She has two complaints on her desk. Developers switch models by hand at the start of each Claude Code session, and the company's Bedrock setup identifies its models by ARNs instead of ordinary model IDs.

Each complaint has its own Claude Code setting. `model` changes the model that Claude Code starts with, which ends the manual switch at launch. `modelOverrides` maps model IDs to a provider's IDs, such as Bedrock ARNs, which is how Aisha connects each model ID to the matching ARN.

Both keys can go in any settings file: the user file `~/.claude/settings.json`, the project file `.claude/settings.json`, the local file `.claude/settings.local.json`, or managed settings. Aisha deploys the ARN mapping through her organization's managed settings and tells developers they can set `model` in their user file.